**`requestState` and stateless MRTR servers**

`requestState` is the field that lets a Model Context Protocol server use Multi Round-Trip Requests (MRTR, 2026-07-28 specification) without maintaining server-side state. The server encodes whatever context it will need into this field of its `InputRequiredResult`, the response that asks for more input, and the client echoes the value back when it retries. The first request and the retry are completely independent, so whichever server processes the retry needs no information beyond what the retry request contains.